**Does the MCP project do any kind of post-mortem once a release is out, and what's in it?**

Yes. Following every Model Context Protocol (MCP) release, the release managers publish a retrospective. It covers five topics:

1. Wait times in the review queue for SEPs, the project's Specification Enhancement Proposals.
2. Readiness at soft freeze.
3. Availability of SDK betas.
4. Critical fixes made after hard freeze.
5. The release managers' workload while cycles overlap, which they do for two months.

If you want to see how long proposals waited for review in a given cycle, or what critical fixes came in after hard freeze, the retrospective for that release is the place to look.